**How many layers of TLS does a Claude Platform MCP tunnel have, and where does each one end?**

There are two, with different endpoints.

Outer mTLS covers the first leg: it carries the MCP request from Anthropic's back end to the tunnel edge, the Cloudflare edge servers that your connector dials out to.

Inner TLS covers the longer span. It is a second TLS handshake performed inside the tunnel's plaintext WebSocket stream, between Anthropic's back end and the proxy, the Anthropic routing component that you run in your network. It passes through the edge and through cloudflared (the connector container) without ending at either, and terminates at the proxy.

This applies to MCP tunnels on Claude Platform, which are in research preview.